Every Amazon Web Services (AWS) customer gained the ability to build with Anthropic's Claude in September 2023. The change came through general availability on Amazon Bedrock, a fully managed service that AWS customers use to reach foundation models securely in the cloud. Anthropic published the news on September 28, 2023, under the title "Claude on Amazon Bedrock now available to every AWS customer".